**Q: Isn't an app like Juno aimed at a pretty small niche? I don't see many chronically ill people around me.**

Marshall Gould, co-founder and CEO of the AI health assistant Juno, disputes that. "A lot of people treat this as a minority community, when in fact one in three adults live with a chronic condition," he said. He also explained why the group is easy to miss: "many people with a chronic condition look fine on the outside, but it's just a mask for trying to live a normal life." Gould and his co-founder both live with chronic conditions. While earning a master's in genomic medicine at Oxford, Gould researched how people with chronic illness use social media.